Mei operates a booking service with a Model Context Protocol (MCP) server. She would like to know whether a request comes from an app with a person sitting in front of it or from an unattended script, and she wonders whether the protocol will tell her soon.

The topic has a name in the MCP roadmap of 2026-11-16: human-presence attestation, a way to distinguish interactive clients from headless agents. Its status is early. It is only under discussion, and it may come into scope as the Agent Identity Working Group forms.

It is not among the deliverables listed for "Agent Identity and Enterprise-Ready Security" in this roadmap period; those are Demonstrating Proof of Possession (DPoP) and agent identity and delegation. Mei shouldn't design her service around it arriving. If it matters to her, raising it with that Working Group is the way to contribute.